Oskar runs the back office of an architecture firm and keeps a folder of half-finished scripts. One crops site photos, one pulls tables out of documents, one models material costs, and one lays out a monthly report. He had assumed that having Claude run code on uploaded files was only for analyzing spreadsheets.

Data analysis is a natural fit, but the pairing of the Files API and the code execution tool in the Anthropic API reaches further. It suits image processing and manipulation, document parsing and transformation, mathematical computations and modeling, and report generation with custom formatting, which covers all four of his chores.

The mechanics stay the same. Oskar uploads a file with the Files API, includes its ID in a container upload block, asks Claude for the work, and downloads generated files with the Files API.